The head of a bank's back-office team wonders whether her reviewers will have to check an AI agent's work forever. If so, she doubts the project saves much effort.

According to Anthropic's forward deployed engineering (FDE) team, most agents in regulated work do launch with a person checking some or all of their output. That arrangement is a starting point. The launch also comes with an agreement with the business and risk teams on what evidence lets them move to reviewing smaller samples.

The FDE team describes human review as coming down the same way a phased rollout widens, and its playbook has teams reduce review as the agent earns trust. Her task for launch is to settle two things with the business and risk teams: how much output gets checked at first, and what evidence justifies checking less.